**Getting from "I noticed something" to the math**

*Q: While dragging points on the scatter Claude made me, sideways moves mattered more than vertical ones. Do I have to go dig through a textbook to find out why?*

You can ask in the same Claude.ai conversation. Describe what you noticed and request the math behind it, and Claude builds a second visual below that shows the formula in action. If your canvas has an influence halo (the marker around the point the fit depends on most), you could write:

```
The influence halo grew when I moved the point sideways but barely changed when I moved it up. Show me the leverage formula and where horizontal distance shows up in it.
```